**Briefing: the React Spectrum (S2) plugin for Claude**

React Spectrum (S2) is a plugin in the Claude marketplace on claude.com. Its listing states the purpose in one sentence: "Build apps with Adobe's React Spectrum component library." React Spectrum is Adobe's library, and the plugin supports building apps with it by providing tools for browsing the library's documentation.

*What it covers.* The listing says that the plugin "provides tools for browsing the React Spectrum (S2) documentation" and names three kinds of activity:

1. Listing the documentation's pages and reading them.
2. Searching for the icons and the illustrations that are available.
3. Looking up the styling token values that are available.

*Where the content comes from.* The plugin draws on the React Spectrum documentation content available at https://react-spectrum.adobe.com. That address is the one documentation location given in the listing.

*Where to find it.* The marketplace page for the plugin is https://claude.com/marketplace/plugins/react-spectrum-s2, and it carries an "Add to Claude" link that opens in a new tab.

A developer working on an app with React Spectrum can therefore turn to this plugin for three sorts of question: what a documentation page says, which icons or illustrations exist, and which styling token values can be used.